**How an outsider can hold a token for your server's audience**

Someone outside your organization may be able to present a token whose issuer and audience both match the settings of your self-hosted Claude Managed Agents server. In that situation the group-to-role mappings under `roles` are the sole barrier. It arises when the `issuer_url` is common to every customer of the identity provider, which is how providers such as GitHub Actions and Google work.